**Evidence for advancing an MCP extension out of Beta**

Moving a Model Context Protocol (MCP) extension past Beta rests on evidence about who has implemented it and what those implementers reported back. Extension Maintainers, the people named in the repository's `MAINTAINERS.md`, SHOULD collect both during Beta and make the record public. SEP-3392, the lifecycle proposal created 2026-09-25, treats that record as the support for advancing, and it is known as the list of known implementations.